An IT administrator, Farid, is evaluating a connector that a colleague found online for the company's AI assistant. Its functions come with labels describing them as harmless, and he considers letting those labels drive his risk review.

The connector is a Model Context Protocol (MCP) server, and its functions are tools, which the AI model can execute. The MCP specification, version 2026-07-28, warns about exactly this kind of label: descriptions of tool behavior, such as annotations, should be considered untrusted unless they were obtained from a trusted server. Tools represent arbitrary code execution, so a reassuring annotation from an unknown server doesn't establish what the code really does. Farid's first question is whether the server itself is trusted. If it is not, he should treat its annotations and behavior descriptions as untrusted.